**Installed by default** and **Required** are the two plugin availability values in a Claude Team or Enterprise organization that put a plugin in place without members installing it. They differ in what members can do next. Under **Installed by default**, the plugin is already installed for every member, and members can turn it off. Under **Required**, the plugin is installed and always on, and members can neither turn it off nor remove it. Both are set in **Organization settings**.